**Missing data at the end of Section 9 in the clinical-trial-protocol skill**

Anthropic's anthropics/healthcare GitHub repository contains a Claude Code skill, clinical-trial-protocol, that drafts preliminary trial protocols for drugs and medical devices. Its step file `04-protocol-operations.md` closes the statistical part of the protocol with Section 9.4.10, Missing Data Handling.

A sensitivity analysis repeats the main analysis under other assumptions about the missing values. The skill specifies five of them:

1. Complete case uses observed outcomes only and assumes the data are missing completely at random (MCAR).
2. Worst-case gives the intervention arm the worst outcome and the control arm the best, which is conservative.
3. Best-case does the reverse, intervention best and control worst, which is optimistic.
4. Tipping point identifies the assumptions that would change the conclusions.
5. Pattern-mixture models outcomes by missingness pattern and applies if the missingness is potentially informative.

Missing covariates get their own rule: complete-case analysis if few are missing, or multiple imputation otherwise. Dropouts are examined by comparing time to discontinuation (Kaplan-Meier, log-rank), tabulating the reasons, and assessing whether differential dropout suggests informative missingness. The report describes the missingness patterns, gives n (%) missing and reasons by arm, and presents the sensitivity results with their impact on conclusions.

The protocol then turns from statistics to operations. The skill tells Claude to write Section 10, "Supporting Documentation and Operational Considerations," at about 400 lines. It opens with 10.1 Informed Consent Process (50 lines), 10.2 Study Discontinuation and Closure (50 lines) and 10.3 Confidentiality and Privacy (40 lines).